A platform engineer at a video game studio deploys everything through Argo CD, and she gave the stack that links Claude to the studio's build tools the name `builds-link`. A diagnostic command copied from Anthropic's troubleshooting steps finds nothing in her cluster.

The commands for MCP tunnels in Claude Enterprise carry defaults, unless a step says otherwise. Helm commands use `values.yaml` and the name `mcp-tunnel`. An install with another name uses that name wherever `mcp-tunnel` appears, so she reads the setup log like this:

```bash
kubectl -n builds-link logs job/builds-link-setup
```

Since she uses Argo CD, she follows the Helm instructions wherever Argo CD has none of its own. The same rule covers `kubectl apply`, including Kustomize. Docker Compose installs have a different convention: their commands run in the install's deployment directory.